**Letting Claude fix a malformed desktop call**

An unusable argument doesn't have to be guessed at. In the computer toolset of the Claude Python and TypeScript SDKs (beta), the driver, your class that operates the desktop, is responsible for validating whatever fields it reads, since the SDK shouldn't be trusted to do so. When a call can't be run, explain the problem in words Claude can act on, because Claude sees that text and can resend the call with better input. The mechanism is `ToolError`, thrown in TypeScript and raised in Python.

```typescript
import { ToolError } from "@anthropic-ai/sdk/helpers/beta/toolsets";

function requirePair(coordinate: number[]): void {
  if (coordinate.length !== 2) {
    throw new ToolError("coordinate must be [x, y]");
  }
}
```